**Can I still redact or fix a memory by hand with my own sandboxes?**

*Since my worker handles the files, I assumed versions and the Console editor only apply to cloud sessions.*

That assumption is mistaken. For memory stores used in self-hosted Claude Managed Agents sandboxes (beta), memory versions, redaction, and viewing or editing memories in the Claude Console all behave as they do for cloud sessions. Self-hosting changes who downloads the store into the sandbox and syncs changes back: your worker does it.

To follow what the agent did with its memories during a session, read the session's event stream. Its memory reads and writes show up there as ordinary tool events, alongside its other tool activity.